A librarian is assembling a disc of unrelated utilities for patrons. One of them is under GPLv3, and he fears that its license would spread to everything else on the disc.

The GNU General Public License v3.0, reproduced for FFmpeg 7.0.2 in the `THIRD_PARTY_NOTICES.md` file of anthropics/skills, handles this with the term "aggregate". It means a compilation of a covered work with other separate and independent works, in or on a volume of a storage or distribution medium, that meets these conditions. The other works are not by their nature extensions of the covered work. They are not combined with it to form a larger program. The compilation and its resulting copyright are not used to limit users' access or legal rights beyond what the individual works permit.

If his disc qualifies, including the covered work does not make the license apply to the aggregate's other parts.